Before approving a new integration, an engineering director at a fitness app company asks a plain question: once an AI agent is connected to the team's release system, what can his staff actually ask it to do?

For the Runway (runway.team) connector for Claude, the marketplace listing names four kinds of use. Users can ask agents for information about their org, apps and releases. They can have agents take actions to move releases forward. They can interact with builds and buckets in Build Distro. They can also manage their team and organization in Runway.

The director can take from this that the connector goes beyond looking things up, since it also lets agents act on releases. All four uses follow from the connector giving AI agents access to the company's Runway instance.